**How a dual-era MCP server chooses its behavior**

A dual-era Model Context Protocol (MCP) server supports both modern and legacy protocol versions, and it selects between them from how the client opens. A request carrying modern per-request `_meta` is served statelessly according to revision `2026-07-28`. An `initialize` request selects legacy semantics (`2025-11-25` and earlier), as specified by the negotiated legacy protocol version. Those semantics are scoped to the stdio process on stdio and to the session on HTTP.